**The `cursor` field on push notifications (MCP Events extension)**

In SEP-3415, the Model Context Protocol Events extension (created 2026-10-05, status Final), every event notification delivered over an `events/stream` push stream includes a `cursor`. Its value is an opaque marker of the subscription's position after that event. The client keeps the newest one for each subscription and supplies it when it reconnects. For event types that do not support replay, the server MAY send `cursor: null`.

```jsonc
{"jsonrpc":"2.0","method":"notifications/events/event","params":{"eventId":"evt_001","name":"email.received","timestamp":"2026-02-19T15:30:00Z","data":{"messageId":"msg_xyz","from":"dsp@anthropic.com","subject":"MCP spec review"},"cursor":"historyId_99842","_meta":{"io.modelcontextprotocol/subscriptionId":1}}}
```